**Meeting orchestration layer in the Zoom plugin's iOS model: what's in it?**

It has two parts, a state machine and delegate fan-out. The definition comes from the iOS architecture guide in the Meeting SDK skill of the Zoom plugin, a partner-built Claude plugin in Anthropic's knowledge-work-plugins repository. A state machine tracks which state something is in and how it moves between states, and delegate fan-out means passing delegate callbacks on to several recipients. Meeting orchestration is the second of the guide's four layers, listed after the UIKit/SwiftUI app layer and before the SDK adapter layer and the backend signature/token service.